telnyx-numbers is a skill included in the Telnyx AI plugin, which is listed in the Claude marketplace on claude.com. It is an offline Telnyx diagnostic on two related subjects, number availability and account ownership. The plugin's listing frames the question it addresses this way: "Does a phone number in an availability search belong to my account?"